# Event reference for an activity view in the Claude Agent SDK for TypeScript

An activity view shows what a session is doing with its repository, directories, tasks and context. The Claude Agent SDK for TypeScript supplies four signals for it.

## `vcs_state_changed`

This version-control event was refined three times. Version 0.3.232 populated the `branch` field for push operations, taking the value from the pushed ref. Version 0.3.234 made the event report the directory in which the shell finished, so a `cd` inside the command is reflected. Version 0.3.238 changed push events to one event per pushed branch. A push of two branches therefore produces two events, and a view should count them as branches and not as push commands.

## `DirectoryAdded`

Version 0.3.219 added this lifecycle hook event to the control protocol. It fires when a new working directory is registered partway through a session, which is the moment to refresh a list of directories.

## `task_started`

For subagent tasks, version 0.3.238 added two fields, `is_backgrounded` and `spawn_depth`. Background Bash tasks also report `is_backgrounded`.

## `context_usage`

Result messages for the `/context` command gained this structured payload in version 0.3.232, along with its new type `SDKContextUsage`. A consumer can draw the context-usage card directly from it, with no need to parse the markdown table.